At month end, the owner of a wholesale bakery wants to see which cafés still owe him money and whether recent payments were actually collected. His records are on the Monk Finance Platform, and he would prefer to ask in ordinary sentences.

The Monk MCP server, a plugin in the Claude marketplace, is meant for this kind of request. According to its listing, the server enables AI assistants to connect directly to a user's Monk instance "to get work done with natural language." The listing gives two examples of that work, checking balances and verifying collections, and adds "and more."

After adding Monk to Claude from claude.com/marketplace/plugins/monk, the owner can phrase his questions about balances and collections in plain words, because the assistant is connected directly to his own Monk instance.